"Which button on my desk phone does what?" is the question a help desk technician hears most often. She plans a self-service page where each employee can see their own phone setup, and she has to pick a permission for it.

The Zoom plugin in Anthropic's knowledge-work-plugins repository includes a Classic OAuth Scopes reference, which lists the APIs tied to each Zoom scope (a named permission). Under `phone:read`, described as "View your phone information", it gives these profile and configuration APIs: Get a user's profile, Get a user's profile settings, Get device line keys information, Get line key position and settings information, List audio items, Get an audio item, List an extension's inbound block rules and List users' phone numbers for a customized outbound caller ID. The two line key APIs address the button question, and the others fill in the rest of the page.